# Handover memo: the customer-feedback prompt for the Claude API

You are inheriting the job that sorts customer comments, so here is how its prompt is built and when to replace it.

We modeled it on Anthropic's customer-feedback example. The user turn opens with a role, gives a task, and specifies the format, all in two sentences, with the comment quoted underneath:

```text
You're a Customer Insights AI. Analyze this feedback and output in JSON format with keys: "sentiment" (positive/negative/neutral), "key_issues" (list), and "action_items" (list of dicts with "team" and "task").
```

Anthropic's sales report example uses the same role, task and format arrangement in the user turn, with an XML template as the format.

Notice that each key is followed by its shape in parentheses: three allowed values, a list, and a list of dicts with two named fields. In Anthropic's example, a complaint about a UI update and pricing produced an object along these lines (shortened here to one entry per array):

```json
{
  "sentiment": "negative",
  "key_issues": [
    "Poor UI/UX in recent update"
  ],
  "action_items": [
    {
      "team": "Product",
      "task": "Conduct usability testing and iterate on UI based on findings"
    }
  ]
}
```

The `key_issues` array holds strings, and `action_items` holds objects with a `team` and a `task`.

Now the decision you may face. If the JSON must follow a schema, use Claude Platform's structured outputs feature instead of this sentence. Prompting remains the right tool only where we need more flexibility than a schema allows, so settle that question before you extend the key list.